An account manager at a property-maintenance ticket triage vendor notices that a new landlord's requests have been going through for days. She draws a conclusion: Anthropic must have approved this customer.

Successful responses can't show that. In a workspace with Enterprise Frontier Safeguards (EFS) on, Anthropic can refuse requests with a 400 approval error such as `storage_not_approved`, but some requests from unapproved user profiles might not be refused. The error therefore doesn't work as a way to find unapproved profiles, and its absence proves nothing about the landlord. The customer's EFS status is reported in `programs.efs` on the user profile.

The requests that went through weren't outside EFS either. EFS still applies to them, and the workspace's bucket holds their safety data.